Code `30308`, with the message `Pincode is not found`, is an error that the agent desk can show in a Zoom Cobrowse SDK demo. It often follows when PIN handling rules are disregarded, for example when users are shown a provisional or debug PIN from a backend pre-start record instead of the one from the customer's `pincode_updated` event. That link between the error and the rules is drawn by the zoom-cobrowse-sdk skill in Anthropic's knowledge-work-plugins repository.